Eval quality does not always rise steadily as effort goes up, which could undermine any search rule that predicts scores. One rule in a Claude cost-reduction search avoids the problem by predicting nothing about quality. Once a model tier passes the quality floor at some effort level, its higher-effort settings are all more expensive than that pass, and a more expensive setting cannot win a search for the cheapest passing one. Skipping those settings is safe however they would score. In the model × effort walk, this rule is the row-drop.